**Worked example: a balances-only refresh with tres-data-collection-commit**

The tres-data-collection-commit skill belongs to the TRES Finance plugin for Claude Code, published in the anthropics/claude-plugins-community GitHub repository. It triggers a "Commit", the Tres Finance job that pulls on-chain data for wallets already onboarded. One of its scripted example dialogues opens with this request: "Can you just pull balances for my Ethereum treasury wallets?"

Claude's first move in the script is to run `get_viewer`, the TRES MCP tool that identifies the org. The wording of the request already points to a mode, yet the question is asked anyway, with the likely answer flagged:

```
What do you want to collect?
  1. Full data collection
  2. Balances only  ← fits "just pull balances"
```

Full data collection covers transactions plus balances, while the second option skips transactions. After the user picks balances only, Claude asks whether to target all wallets or specific ones, and the user names Treasury Hot and Treasury Cold. A query to `internalAccount` resolves those two names to wallets, which then appear with address and chain in a summary:

```
About to trigger a Commit in Tres Finance:
  Mode:    Balances only
  Wallets: 2 selected
           - Treasury Hot (0x1887...3Cdd, ETHEREUM)
           - Treasury Cold (0x89Ba...92a8, ETHEREUM)
Shall I run it now?
```

Only when the user answers "Go." does the mutation run:

```
triggerCommit(balancesOnly: true, internalAccountIds: [...])
```

The closing message reports that the commit was triggered and gives its Commit ID. This order of org lookup, mode question, wallet question, summary with confirmation, trigger and report is the fixed sequence that both of the skill's examples follow.